# Tracing one JWT from Google Cloud to a Claude API access token

This walkthrough follows a batch job on Google Cloud that calls the Claude API directly through Workload Identity Federation (WIF). WIF authenticates workloads with short-lived OpenID Connect (OIDC) tokens from an identity provider the organization already operates. Google Cloud is one such provider, as are AWS IAM and any standards-compliant OIDC issuer.

1. **The job obtains a signed JWT.** The Google Cloud metadata server supplies it. Nobody minted a static secret for the job, so none has to be stored in CI or rotated, and none can leak.
2. **The job names a rule.** The SDK posts the JWT to `POST /v1/oauth/token`. The request identifies one federation rule (`fdrl_...`), the Console resource that maps matching JWTs to a service account. Anthropic does not look through the other rules for a fit.
3. **Anthropic verifies the signature.** It needs the provider's public keys, and the JWKS source on the registered federation issuer says where they come from. The default, `discovery`, suits providers that serve `/.well-known/openid-configuration` at the issuer URL. The alternatives are `explicit_url`, which points straight at a JWKS endpoint, and `inline`, which takes an uploaded key set for an issuer that the public internet cannot reach.
4. **Anthropic checks the claims.** The JWT must satisfy the match criteria of the named rule.
5. **A token comes back.** It is a short-lived `sk-ant-oat01-...` access token bound to the rule's service account. Its lifetime comes from the rule's `token_lifetime_seconds`, which is 3,600 unless changed and can be set anywhere from 60 to 86,400.
6. **The SDK keeps it fresh.** It sends the token on every request and reruns the exchange before expiry.